**Environment permissions by role**

`admin` and the server API key have full control of environments on a self-hosted Claude Managed Agents server: they create, change, and delete environments, and they create environment keys. Callers signed in through single sign-on with the `developer` or `user` role have narrower access. They can list environments, read them, and run sessions in them, and the two roles are equal in this respect.